Suppose a script should ask `claude-opus-5-6` one question through the Claude API and log the answer. It needs a user message, a `max_tokens` value and the model name, and afterward it must check each returned block for the type `"text"` before reading its text. The Anthropic TypeScript SDK call that sends this request is `client.messages.create()`:

```typescript
const client = new Anthropic();

const message = await client.messages.create({
  model: "claude-opus-5-6",
  max_tokens: 1024,
  messages: [{ role: "user", content: "Name three uses of a hash map." }]
});

for (const block of message.content) {
  if (block.type === "text") console.log(block.text);
}
```